**I forced a prefix mismatch against Claude Sonnet 5.5 and got a 400. So I only need an exception handler, and the silent path can be ignored?**

That conclusion goes too far. A 400 containing `bound to a different conversation` shows that this one request got the error case of the prefix check, the Claude API's test that `system`, `tools`, and earlier messages are unchanged since a thinking block was produced. The other outcome, visible with the `thinking-binding-controls-2026-08-01` beta header, is a 200 whose `input_transformations` holds `thinking_mismatch_allowed` entries, meaning failing blocks reached the model with no error.

Neither result predicts later requests to Claude Sonnet 5.5, so with `prefix_mismatch_behavior` unset, handle both. For a single behavior, make the integration append-only or send `"error"` on every request.